# How to Search for a Native Connector (Small Business Plugin)

These are the steps that the build-connector skill in Anthropic's Small Business plugin gives Claude for checking whether a named tool can already be reached.

**1. Search by exact product name.** Call `ToolSearch` with the product's name as the query:

```
ToolSearch({query: "ServiceTrade", max_results: 5})
```

**2. Retry once by category.** When nothing relevant comes back, replace the brand name with the vendor's category, such as `"field service management"`. The skill allows for a single retry.

**3. Collapse duplicate hits.** One connector can appear twice in the results: once as the owner's own entry and once as the plugin's `small-business:<name>` registration. Both refer to the same connector. Use the entry that is authorized, and when both are, use the owner's.

**4. Read a miss correctly.** `ToolSearch` sees only the connectors already configured for this session. An empty result leaves open the possibility that a server exists and simply hasn't been added yet.

**5. Search the MCP Registry.** After an empty `ToolSearch`, check whether an MCP server for the tool exists anywhere in the open ecosystem. First look through `ToolSearch` for a `SearchMcpRegistry` tool, which some hosts expose natively, and call it with the product name if it is there. Otherwise call `WebFetch` on this address:

```
https://registry.modelcontextprotocol.io/v0.1/servers?search=<exact product name>
```

That address is a public API needing no authentication, and it serves the same underlying data.